**Q: When I paste a document into a chat, that becomes part of the model's knowledge, right? Isn't it all the same memory?**

Claude Academy's AI Capabilities and Limitations course treats these as two separate properties of an AI model. Knowledge is what the model absorbed during training, and it is frozen at the knowledge cutoff date. Working Memory is what the model is paying attention to right now: your prompt, your documents, and your conversation. A document you paste into a chat belongs to Working Memory rather than to Knowledge. Working Memory has a limit of its own, too. Of the four properties the course covers, it says Working Memory is the one with the hardest edge.